**I started a Cowork session from a project, and what Claude made isn't in the project. Bug?**

That's expected. Claude Cowork won't change a project's contents, so you need to add anything you want to keep to the project yourself.

The project acts as input. From a project you can start either a chat or a Cowork session, and Claude uses the project's knowledge as context. Projects are available on every Cowork surface, with one restriction: a project tied to a local folder supports Cowork sessions on desktop only, so start those sessions from the Claude Desktop app.